**Thinking is optional on every current Claude model, isn't it? That's how I remember it working.**

That no longer holds across the lineup. Claude Fable 5.2, Claude Opus 5.6, and Claude Sonnet 5.6 have adaptive thinking that is always on. Claude Haiku 5.5 and the legacy Claude Sonnet 5.5 use adaptive thinking too, but without the always-on label. On Claude Sonnet 5.5 it is on by default, and `thinking: {type: "between_tools"}` at `high` effort or below turns off up-front thinking.

You may be remembering extended thinking, which is a separate mechanism: the manual `budget_tokens` mode on earlier models. With adaptive thinking, the model decides how much to think, and the effort parameter steers that decision.